**Custom tool with `auto` policy: OK to serve it from inside the sandbox?**

*Self-hosted Managed Agents. Simplest setup is one container for everything.*

Split it out. For self-hosted sandboxes in Claude Managed Agents (beta), any custom tool that needs the `auto` or `always_ask` permission policy should be served from a process the sandbox can't reach.

The reason lies in what a permission policy controls, which is whether the model's call to the tool runs. Anthropic cannot enforce that policy against code running on the worker's host. In your one-container layout, a `bash` command run by the agent counts as such code, and the policy does nothing to stop it from reaching the tool's code or credentials directly. Serving the tool from an unreachable process removes that direct route.